Before printing a Claude API reply, a Rust program can check for two outcomes: a refusal and a truncated answer. A truncated answer calls for a larger `max_tokens` and shows up as `StopReason::MaxTokens`. A refusal shows up as `StopReason::Refusal`, with more information in `message.stop_details`. In the `anthropic` crate (Rust SDK, beta), either value arrives wrapped in `Some(...)` in the optional field `message.stop_reason`.

```rust
use anthropic::types::messages::StopReason;

match message.stop_reason {
    Some(StopReason::MaxTokens) => eprintln!("Truncated, increase max_tokens"),
    Some(StopReason::Refusal) => eprintln!("{:?}", message.stop_details),
    _ => println!("{}", message.text()),
}
```